Both `web_search` and `web_fetch`, the web tools of Claude Managed Agents, run on Anthropic's servers regardless of the environment type. As a result, a self-hosted environment does not limit the hosts they reach, and neither does an environment with `unrestricted` networking. The one networking choice that restricts them is `limited`, whose `allowed_hosts` list applies to the two tools. To filter them in any environment, use `allowed_domains` or `blocked_domains` on the tool's `configs` entry.